A nightly job at a construction-estimating firm copies Claude usage figures into the company's data warehouse. While reviewing the job, a developer notices that its requests say nothing about which application is sending them, and asks whether they should.

They should. Anyone building an integration on the Usage and Cost API, the legacy Admin API for usage and cost reports in Claude Console organizations, is asked to set a User-Agent header. The header helps Anthropic understand usage patterns. Its suggested form is an application name, a version and a URL:

```text
User-Agent: YourApp/1.0.0 (https://yourapp.com)
```

The developer substitutes the job's own details and sends the header alongside `anthropic-version` and `x-api-key`. Because this API is legacy, new integrations belong on the Usage and Cost Analytics API, which is in beta.